Priya is the only engineer at a three-person company building a scheduling app. She spends most of her day in a coding assistant and wishes she could raise cloud infrastructure questions there, with someone who understands early-stage companies on Amazon Web Services. A plugin made for that is AWS Startup Advisor, which is listed in the Claude marketplace on claude.com. Its listing says the plugin "puts an AWS Startups Solutions Architect in your coding assistant." Priya's wish matches that description, because the architect's role sits inside the tool where she already writes code. She can read the listing at https://claude.com/marketplace/plugins/aws-startup-advisor-aws, where the plugin's other described tasks appear, including recommending an architecture and investigating production incidents.